A support engineer is debugging a tool that fails inside a long-running Claude task in the cloud. He asks his administrator to start recording tool arguments, and the change is saved, but the task's events never show them, even after it stops and resumes.

In Cowork's OpenTelemetry monitoring (Team and Enterprise plans), the **Content capture** checkboxes control what events carry beyond metadata. **Tool inputs** was clear when this session started. Content from a checkbox that was clear at the start of a chat or cloud session arrives only from a new chat or session, so the engineer should start a fresh one and reproduce the failure there.

Cowork sessions on a user's computer that already started can also keep the selection they started with. The checkboxes, found under **Organization settings > Data and privacy**, aren't shown to every organization yet.